**`client.beta.sessions.events.send()` in Python**

`client.beta.sessions.events.send()` delivers events to an existing Claude Managed Agents (beta) session. To assign a task, pass the session's ID and an `events` list holding a `user.message` event whose `content` contains a `text` block. Here `client` is an `anthropic.Anthropic()` instance and `session` came from `client.beta.sessions.create()`:

```python
client.beta.sessions.events.send(
    session.id,
    events=[
        {
            "type": "user.message",
            "content": [
                {"type": "text", "text": "List the files in your working directory."},
            ],
        },
    ],
)
```

The session event stream then lets you watch the agent's work in real time.